An operations analyst at a furniture maker asks the same question about four groups of people: how will market changes affect them? The answer about employees never depends on the answer about investors, yet his loop handles them one by one.

Parallelization suits this job. In the Claude Cookbook notebook "Basic workflows" (December 19, 2024), parallelization distributes independent subtasks across multiple LLM calls for concurrent processing. It fits when one prompt applies to several inputs and no analysis needs another's result. Prompt-chaining, from the same notebook, is for sequential steps that build on previous results.

The Python helper below is sample code, not production code. `llm_call` comes from the notebook's `util` module.

```python
from concurrent.futures import ThreadPoolExecutor
from util import llm_call

def parallel(prompt: str, inputs: list[str], n_workers: int = 3) -> list[str]:
    with ThreadPoolExecutor(max_workers=n_workers) as executor:
        futures = [executor.submit(llm_call, f"{prompt}\nInput: {x}") for x in inputs]
        return [f.result() for f in futures]
```